**Q: Which prompt-writing methods does the Claude Academy Vertex AI course cover?**

Four techniques have their own lessons in the "Prompt engineering techniques" module of the Claude Academy course "Claude with Google Cloud's Vertex AI":

- Being clear and direct
- Being specific
- Structure with XML tags
- Providing examples

An introductory lesson titled "Prompt engineering" comes before those four, and a quiz on prompt engineering techniques follows them. The module is the third in the course, placed after "Prompt evaluation" and before "Tool use with Claude".